Once a bug report has been sent on to engineering, the email-agent demo in anthropics/claude-agent-sdk-demos marks the email that the customer wrote. The mark goes on the original message, identified by the `emailId` parameter, and not on the forwarded copy. Ordering matters here: the TypeScript handler of the one-click action `forward_bugs_to_engineering` awaits the send first, so a send that throws skips this step. The marking itself is `context.addLabel` with the value `"FORWARDED_TO_ENG"`.

```typescript
await context.addLabel(emailId, "FORWARDED_TO_ENG");
```